"Not found" is all that a wine-pairing site's preflight script reports after someone updated the model setting by hand. The script asks Claude Platform how much traffic that model allows, and the developer suspects the URL has moved.

```python
import anthropic

client = anthropic.Anthropic()
rate_limits = client.organization.rate_limits.list(model=configured_model)
```

This Python call uses the Rate Limits API, which needs Admin API credentials. When `model` is passed, a 404 error means the string matched no rate limit group, the set of limits shared by several model versions. Every model that the organization has access to matches its group, so the edited string is what needs checking.

To compare it against valid values, call `client.organization.rate_limits.list()` with no filter. On each `model_group` entry, `models` lists every model ID and alias that counts against that group's limits.